A principal preparing for a staff meeting realizes she can see report cards in one place and test scores in another, but never both at once for the same child. She asks whether her school is unusual. In Anthropic's case study on Panorama, John Kennedy says it is not. Kennedy was formerly founder and CEO of Mesa, which Panorama acquired in 2023. In his words: "One of the biggest challenges for school districts is that their data is fragmented across different systems. Student grades, assessment results, and screening data all exist in separate places, making it nearly impossible to get a complete view of how students are performing." Panorama's Claude-powered tools for K-12 educators are aimed at this fragmentation.